**My query compares `period_days` from Claude Code's `retention_sweep` event to a number and behaves oddly. How should I find machines that ignore our retention policy?**

The likely cause is the data type. In the `retention_sweep` OpenTelemetry event, which reports Claude Code's cleanup of local files past the retention period, `period_days` is a string. So are the counters. Cast them to numbers before you compare them.

Once the cast is in place, either of two signs shows that a machine isn't applying the `cleanupPeriodDays` value from your managed settings:

- `used_default` is `"true"`
- `period_days` differs from your managed value

One sign is enough, so write the rule to match on either condition.